**Everyone is locked out of claude.ai after our identity provider change**

*Help. We changed our IdP in the middle of moving off Claude Enterprise and now nobody can sign in to claude.ai. Who do we contact?*

Contact Anthropic Support, and send the message from the email address of an Owner or the Primary Owner of your Claude Enterprise organization.

The lockout matters during a move to Claude Desktop on a third-party provider because sign-in import of history needs claude.ai. For that kind of migration, the guidance is to postpone changes to the claude.ai SSO connection and SCIM directory until the last import, or to schedule the switch between waves of users.